A network security manager at a hotel group enforces policy for company apps from Netskope One. The group has just bought Claude Enterprise, and he wants it handled in the workflows that his analysts already use rather than in a side spreadsheet.

Netskope's integration with the Claude Compliance API connects Claude Enterprise directly to the AI security features of the Netskope One platform. It provides asset, identity, and activity visibility, policy enforcement, data security, and security posture management. The integration is available in private preview, which he should factor into his rollout plan.

On the Claude side, only the Primary Owner can enable the Compliance API, from Organization settings > API. An access key comes from "+Create key" under Keys on the same page, and an Owner's key is limited to their own organization. The Netskope setup guide covers the connection itself.